**Worked example: reviewing a bot-sent alert for Zoom Team Chat**

Suppose a developer wants a reminder to appear in Zoom Team Chat every morning, sent by a bot. The team-chat skill of the Zoom plugin, a partner-built Claude plugin in Anthropic's knowledge-work-plugins GitHub repository, gives an outline to check the design against.

*Which API fits?* For sending as a bot, the skill points to the Chatbot API. Its sequence has three parts: a cron job (a task started by a scheduler at set times) triggers, the job requests a bot token, and it sends a message card.

*What if the reminder should come from a person instead?* Then the skill's other route applies, the Team Chat API. Cron still triggers the run, but the job refreshes the user token and sends a message to a channel. The developer wants a bot, so the Chatbot API sequence stays.

*Does the draft fall into a known pitfall?* Imagine that the developer's first version has two traits. It writes the bot token to an ordinary readable text file, and it sends a card every time it is launched, whether or not that morning's reminder has already gone out.

The skill's warnings catch both. Tokens should not be stored in plaintext, so the readable file has to go. The cron job should also be idempotent, meaning that repeated runs produce the same result as one run, so that duplicate messages are avoided. A second launch on the same morning should therefore not produce a second card.